**Everyone on my team gets our org's Claude Code settings except me. I do have a custom `ANTHROPIC_BASE_URL` in my shell profile. Related?**

Yes. Claude Code doesn't fetch server-managed settings (your Team or Enterprise organization's configuration from Anthropic's servers) for your sessions when your shell exports a non-default `ANTHROPIC_BASE_URL`. Exporting any `CLAUDE_CODE_USE_*` provider variable has the same effect.

You can confirm it in two places. From a terminal, run:

```
claude doctor
```

Inside a session, use `/status`. Both tell you that the fetch was skipped and what caused it.